Before each real request, a parcel-quoting service written in Java estimates input size with the token counting endpoint, passing the same settings that compel Claude Sonnet 5 to call its rate tool. With Claude Opus 5.6 as the model, even the estimate fails.

Claude Opus 5.6 doesn't support forced tool use. A `tool_choice` of type `any` or `tool` returns a 400 error, and the token counting endpoint rejects those types as well:

```text
tool_choice: type "tool" and "any" are not supported for this model.
```

The field is `toolChoice` in the Java and PHP SDKs and `ToolChoice` in C# and Go. Code coming from Claude Opus 5, 4.8, 4.7, 4.6, 4.5, 4.1, or Claude Sonnet 5 that forces calls must change. The parcel service should send `auto` in both places and handle responses that contain no `tool_use` block.